**Is it safe to resend a version change after a server error?**

Yes. In the Claude Enterprise Plugins API, changing a plugin's served version can be repeated after any `5xx`; back off between attempts and cap them at a number you pick. Most `503` responses pass, for instance when a scan result is unavailable, but a lasting one calls for another version or a message to support. An error does not prove that nothing changed. Before stopping, read `served_version_id` through `GET /v1/organizations/plugins/{plugin_id}`, which needs `read:plugins` and is `client.organization.plugins.retrieve(plugin_id)` in Python.